# How to set up a review with /termination-review

These steps cover the opening of a review under the termination-review skill in the employment-legal plugin (repository anthropics/claude-for-legal), as the skill instructs Claude to carry them out.

**1. Load the configuration.** Read `~/.claude/plugins/config/claude-for-legal/employment-legal/CLAUDE.md`, which supplies termination review triggers, high-risk flags, severance practice and jurisdiction rules. The later work (checking every flag, fixing final pay timing for the jurisdiction, and handling severance and release where applicable) draws on it.

**2. Settle the matter context.** Check `## Matter workspaces` in that file. For in-house users the feature is off by default, and practice-level context applies. If it is on and no matter is active, ask which matter the review belongs to. The user can say `practice-level` or run:

```
/employment-legal:matter-workspace switch <slug>
```

Then load the matter's `matter.md` and write outputs to its folder. Another matter's files are never read unless `Cross-matter context` is `on`.

**3. Prepare the output.** The work-product header from the `## Outputs` section goes first, always, and its wording depends on the user's role. Where the configuration references seed termination memos with a memo format, match it.

**4. Collect the basic facts (Step 1 of the workflow).**

- Employee name, or role if the review stays abstract
- Jurisdiction where the person works
- Reason: performance, misconduct, RIF (reduction in force) or position elimination
- Length of employment
- Age, which bears on release requirements under older-worker protections
- Whether others are being terminated in the same decisional unit or program, which bears on group-termination release rules
- Planned termination date